**Muting, listing and exiting in a Component View meeting**

Only the host can end a meeting embedded through the Zoom Meeting SDK for Web's Component View, and the call for it is `client.endMeeting()`. Leaving is done with `client.leaveMeeting()`. For audio control there are `await client.mute(true)` and `await client.muteAudio(userId, true)`, and a given user's video is controlled with `await client.muteVideo(userId, true)`. An app that needs the list of all participants calls `client.getParticipantsList()`, and one that needs the current user calls `client.getCurrentUser()`.

```javascript
const participants = client.getParticipantsList();
await client.muteVideo(userId, true);
```